### `categories` and `kind` in the `getContextUsage()` response (TypeScript Agent SDK)

`categories` holds the per-category token totals in the response from the TypeScript Agent SDK's `getContextUsage()`. Each entry has a `kind` of `"used"`, `"free"`, `"buffer"` or `"deferred"`, which are the same values that `SDKContextUsageCategory` uses. Classify rows on `kind` rather than on `name`, which is a display value. The `kind` field requires Agent SDK v0.3.268 or later.

```typescript
// q is the Query object that query() returned
const usage = await q.getContextUsage();
const used = usage.categories.filter((row) => row.kind === "used");
```